# Briefing: Where Each Credential Goes in the Zoom Plugin's Chatbot

The chatbot setup guide in the Zoom plugin for Claude (anthropics/knowledge-work-plugins) expects a developer to arrive with the environment setup completed and a .env file created for five credentials: Bot JID, Client ID, Client Secret, Account ID and Secret Token. The file names them `ZOOM_BOT_JID`, `ZOOM_CLIENT_ID`, `ZOOM_CLIENT_SECRET`, `ZOOM_ACCOUNT_ID` and `ZOOM_VERIFICATION_TOKEN`, and adds `PORT=4000`.

**Client ID and Client Secret obtain the access token.** `getChatbotToken()` joins them with a colon and base64-encodes the pair for an `Authorization: Basic` header. It POSTs `grant_type=client_credentials` to https://zoom.us/oauth/token as application/x-www-form-urlencoded and returns the `access_token` field of the JSON response. This is the OAuth client_credentials flow.

**The Bot JID identifies the sender.** A JID is an address-style identifier, and the bot's is an address at xmpp.zoom.us. It fills `robot_jid` when the bot POSTs JSON to https://api.zoom.us/v2/im/chat/messages under an `Authorization: Bearer` header. The other body members are `to_jid` for the recipient, `account_id` and `content`.

**The Secret Token checks incoming webhooks.** Stored as `ZOOM_VERIFICATION_TOKEN`, it keys an HMAC-SHA256 over the string `v0:{timestamp}:{JSON.stringify(req.body)}`, where the timestamp comes from the `x-zm-request-timestamp` header. The `x-zm-signature` header must equal `v0=` followed by the hex digest. A missing header or a mismatch throws an error.

**The Account ID has its own variable.** It is stored as `ZOOM_ACCOUNT_ID`, while the `sendChatbotMessage` function takes the value for `account_id` from its `accountId` argument.